**Q: We have one big internal MCP server with every tool we've ever built and no login. Fine to put it behind a Claude Platform MCP tunnel as is?**

Both parts should change first. With MCP tunnels on Claude Platform (research preview), every upstream MCP server, meaning a server behind the tunnel, should require OAuth as the MCP authorization spec describes. The tunnel has its own transport authentication, and OAuth adds defense in depth on top of it. OAuth also lets you authorize individual users at the data layer.

Scope matters as well. Each server should expose only the tools and data that its purpose requires, so trim that catch-all server down to what it actually needs to offer.